# Decision guide: how much of the method to leave to Claude

Claude Academy's AI Fluency for Scientists course (beta) describes several ways of assigning work to Claude. The questions below help a researcher choose among them.

**Does the method itself matter?** If so, give Claude steps. A protocol that must be the same every time belongs here. Claude follows the instructions and does the job as you would, so you get your own method completed faster.

**Can you say what success looks like, and are you open to a better method?** If both answers are yes, give Claude the outcome. Describing the result and a clear picture of success leaves Claude free to choose an approach you might not have thought of.

Neither style is always better. The task decides which one fits.

**Do you need to be present for every move?** In a chat, you direct each step, which means the AI saves you time only while you are there. Working agentically means handing over a whole workflow and knowing whether the result can be trusted. The course's lessons on agentic work end with two products: a tested skill that does part of your work the way you would, and an agent that reports on your field every week.

**Does the AI know your work yet?** AIs tend to give generic answers when they lack context about it. The course shows what an AI needs to know, including your research, methods and goals, and how to make that context persist between sessions.

| Situation | Approach |
|---|---|
| Fixed protocol | Steps |
| Definable success, flexible method | Outcome |
| Workflow you want off your hands | Agentic handoff, with testing |
| Generic answers | Persistent context |